**Is there a standard setup for a fresh Python project that talks to the Claude API? I want the SDK in its own virtual environment.**

Three lines in a terminal get you there:

```bash
mkdir claude-quickstart && cd claude-quickstart
python3 -m venv .venv && source .venv/bin/activate
pip install anthropic
```

Line one makes a directory named `claude-quickstart` and moves into it. Line two creates a virtual environment called `.venv` and activates it. Line three installs `anthropic`, the Anthropic SDK for Python. For credentials, either sign in with `ant auth login` or set the `ANTHROPIC_API_KEY` environment variable. The SDK reads that variable automatically, and it uses your CLI sign-in unless the variable is set. Your code can then begin with `import anthropic`.